**Q: I have no evals for my Claude-powered app yet. Can I just run `hillclimb` and let it improve things?**

Not as the first step, because `hillclimb` works against an eval that already exists. Claude Code's bundled `/claude-api` skill has one subcommand for making the eval and another for improving against it, and both need Claude Code v2.1.259 or later.

Start by building an eval set for your Claude-powered app:

```text
/claude-api build-eval
```

Once an eval exists, have Claude Code iteratively improve the app against it:

```text
/claude-api hillclimb
```

Type both at the Claude Code prompt. If your app already has an eval, `hillclimb` is the subcommand to use.